"Use connect tokens for this tunnel" and a **Beta token** are two signs on a Claude Enterprise MCP tunnel's page in claude.ai, and either one points to the same pair of starting points. The tunnel may run a `3.0.0-alpha` release of the Helm chart, which calls for the alpha upgrade procedure. It may instead run release 3.0.0 or later after an upgrade from alpha, which calls for the normal upgrade. For these tunnels, and for those marked "This is a beta tunnel", the banner or token decides the path, and the **Beta** badge does not.